A freelance developer inherited a Model Context Protocol (MCP) integration that checks a server for updates in a loop. He learns best from working code, and he wants to know who is meant to supply samples and a guide for moving away from that loop.

Both fall within the scope of the MCP Tasks and Events Working Group. On the code side, it covers reference implementations: SDK components that demonstrate server-initiated notifications and client-side callback handling. On the writing side, it covers the Tasks specification (Tasks being MCP's foundation for durable asynchronous execution), along with specification sections on event-driven patterns and migration guidance from polling-based approaches. His loop is polling, so the migration guidance is the part aimed at him. Being in scope doesn't mean that an item has shipped: the group lists reference implementations in Tier-1 SDKs among its active work items.